# Questions and Answers: Finishing a Protocol with the Clinical Trial Protocol Skill

The clinical-trial-protocol-skill, published in the anthropics/life-sciences GitHub repository, generates clinical trial protocols for medical devices or drugs. These answers concern the end of its Full Protocol mode, which spans Steps 0 through 5.

**Which file is the finished product?**
The final deliverable is a complete protocol in markdown, located at `waypoints/protocol_complete.md`. Step 5 creates it by concatenating all of the section files.

**What appears on screen after Step 5?**
A completion message called the Final Summary. It opens with the intervention name, its type (device or drug) and its indication, and continues with the protocol details: design, sample size, endpoints and duration. It also lists all completed steps, states where the final protocol file is, and names the waypoint files for reference. Waypoints are the files in which the steps save their results. A thank-you message closes it.

**Does a completed protocol mean that a study can begin?**
No. The Final Summary includes disclaimers stating that an FDA Pre-Sub, a biostatistician review and IRB approval are required. Pre-Sub refers to an FDA Pre-Submission meeting. The skill also states that its output is not an official FDA or IRB determination or approval, and is not medical, legal or regulatory advice.

**What happens if Step 5, or any earlier step, fails?**
The skill's instruction to Claude is the same for all six steps: ask the user whether to retry or exit, and save the current state so that the workflow can be resumed later. A user who exits after a failure can restart the skill and continue toward `waypoints/protocol_complete.md`.